A product built partly on direct model calls and partly on Claude Managed Agents can show reasoning status lines in only the first part. Those lines come from a display value inside the `thinking` field, and agents lack that field, so their progress is followed with session events. A streamed Messages API call does have it:

```python
thinking={"type": "adaptive", "display": "titles"}
```

That Python SDK argument, sent with the beta `thinking-display-titles-2026-12-01`, turns on thinking titles. If the call doesn't stream, the API treats `"titles"` as `"omitted"`.